**`fig.to_html(include_plotlyjs=False, full_html=False)`**

This plotly call is how the Claude Cookbook data analyst agent, built on Claude Managed Agents, is told to embed each chart in its HTML report. The agent's system prompt lays out a three-part pattern for multiple charts in one file: a separate `go.Figure()` per chart, this Python call to embed it, and plotly loaded from the CDN a single time in `<head>`. The instruction reads:

```
- Build each chart as its own `go.Figure()`, embed with
`fig.to_html(include_plotlyjs=False, full_html=False)`, and load plotly
from the CDN once in <head>.
```